Deciding which editorial opportunities come first can rest on supplied Search Console Insights generative AI query groups, impression-share buckets and business relevance, with no exact search volumes invented along the way. That is how the Claude marketplace listing for the AEO & AI Overview Optimizer plugin by Automations.app describes the Agent Skill named `aio-insights-query-opportunity`.